**Supervision models in Claude for Law School Clinics**

The cold-start interview, the professor's one-time setup in the Claude for Law School Clinics plugin, offers three supervision models:

1. **Formal review queue**: client- or court-bound output queues, the professor approves, and all is logged.
2. **Configurable flags, informal review**: certain triggers label output, with no queue mechanism.
3. **Lighter-touch**: standard safeguard labels go on everything, and the professor supervises through existing clinic structure such as case rounds and one-on-ones.

The README treats formal review as an open question, since some clinics want a hard gate and others find it overly prescriptive.